**`schema_enforcement_failed` inside a message thread**

`schema_enforcement_failed`, the stop reason that models later than Claude 5.5 can use for structured output that misses its schema, has two differences on Claude API message threads. First, the failed response can remain part of the thread, so you start a new thread that doesn't include it. Second, if a stream on the thread has already sent part of a strict tool call (a call to a tool marked `strict: true`), that stream finishes with an `error` event.